**Switching models can change effort silently**

Swapping Claude Haiku 5.5 for Claude Sonnet 5.6 or Claude Opus 5.6 leaves the default effort unchanged at `medium` on the Claude API. Swapping it for Claude Fable 5.2 moves the default to `high`. The setting involved is the effort parameter, which steers adaptive thinking. Not every Claude model accepts it: a missing default in a model's listing means the parameter is unsupported there.